**Describing the workflow in words instead of hard-coding it**

Tomasz automates reporting for a logistics company. His script fixes each step in code (start workers, poll them, gather results, stop them), and every change of plan means another edit.

In the async subagents pattern of the Claude Cookbook recipe "Async multi-agent orchestration" (June 2026, Anthropic Python SDK plus `asyncio`), the sequence comes from a plain-language first user turn. The lead, the agent that spawns helpers, receives it through the recipe's `run_agent` function:

```python
first_user_turn=(
    "Spawn three helper agents. Instruct each to sleep a different number of seconds "
    "(1, 2, 3), report back to you 'done, slept Ns', then wait for your further "
    "instructions. After that, check that they're running, collect all three reports, "
    "then dismiss all three helpers. Finish with a one-line summary."
),
```

The Python code supplies tools for spawning, checking status, messaging and cancelling, while the prompt gives the order. Tomasz can write his reporting plan in the same place.